A builder with roughly 3 hours to spend on AI collaboration skills can earn a completion badge on Claude Academy in that time. The route runs through 9 lessons and ends with a single quiz, and finishing this final course quiz is the step that earns the badge. These are the length and format of the AI Fluency for Builders course.